**Server-side MCP access is blocked; a self-hosted client still works**

When Messages API requests with `mcp_servers` fail with `organization_mcp_servers_disabled`, Claude can still be given Model Context Protocol (MCP) tools. The organization setting behind that error, **Allow access to the MCP connector**, leaves alone any MCP client that a developer runs. The application connects to the MCP server itself, converts the server's tools into Claude API tools, and passes them to the SDK's tool runner. Anthropic's SDKs supply that conversion as client-side MCP helpers, for example `mcpTools(tools, mcpClient)` in TypeScript or `mcp.NewBetaTools(tools, session)` in Go.